**Q: Do I have to deserialize a JSON string to get at tool arguments in a Claude beta response? I'm on the C# SDK and was about to parse `Input` by hand.**

No parsing step is needed, since `Input` isn't a string. On a `BetaToolUseBlock`, the block that represents Claude's tool call on the beta Messages endpoint, `Input` is an `IReadOnlyDictionary<string, JsonElement>`. Argument names are the keys, and each value is a `JsonElement`. Narrow the response block with `TryPickToolUse`, index the dictionary by argument name, then call the extractor that matches the value's type, such as `GetInt32()` or `GetString()`.

```csharp
foreach (BetaContentBlock block in resp.Content)
{
    if (block.TryPickToolUse(out BetaToolUseBlock? tu))
    {
        int a = tu.Input["a"].GetInt32();
        string s = tu.Input["name"].GetString()!;
    }
}
```

This example assumes a tool with an integer argument `a` and a string argument `name`.